An admin who wants different Microsoft Foundry settings or different disabled features per user in Claude for M365 cannot rely on extension attributes while the add-in signs in through Anthropic's Entra application. Those attributes reach the add-in for just eight connection keys covering the LLM gateway, Bedrock direct, and Vertex AI direct paths. A key outside that set, such as `disabled_features` or a Foundry direct key, goes in the manifest by default. Varying it by user calls for a bootstrap endpoint that returns the value.